**Q: No past cases with right answers. How does launch-your-agent test my agent?**

The launch-your-agent skill for Claude Managed Agents adapts to what you have:

- **One known-good artifact:** the rubric is derived from it.
- **Real inputs, no right answers:** you mark each rubric criterion pass/fail by hand on run #1, which sharpens the rubric for run #2.
- **No real data:** Claude synthesizes 2–3 plausible test inputs with you and flags the first week of real usage as the eval.

Sensitive real data is used only if you're comfortable, since there is no ZDR and the sandbox and Anthropic store session data. Otherwise you hand-redact it or use synthesized look-alikes.